`client.beta.sessions.create()` starts a Claude Managed Agents session, and in Anthropic's Deal Desk workshop it is TODO 2, written in `app/api/sessions/route.ts`. The app's "New Session" modal POSTs to that route. The starter README calls this step "the big one", since the call wires together the agent, the sandboxed environment, and the memory and file mounts. When the modal's MCP toggle is on, the call also attaches the vault that holds MCP credentials, using this parameter:

```ts
vault_ids: [ids.vault]
```